Ayesha, a bioinformatics researcher, wrote a few lab skills and commands for Claude Code and filed them under a name borrowed from Anthropic's own. After an upgrade they vanished, and she wants them back.

Claude Code 2.1.282 stopped loading skill folders, command files and workflow commands in the `anthropic-skills` or `claude-ai` namespace, meaning the name they are grouped under. Plugins were treated differently: a plugin with one of those names still loaded, but it yielded name ties to skills synced from claude.ai.

The next release narrowed this. Claude Code 2.1.283 reverted the reservation of the `claude-ai` name, so skills, commands and workflows so named load again. If Ayesha used `claude-ai`, upgrading to 2.1.283 restores her files. The revert covered only that name, so files under `anthropic-skills` are not brought back by it.